**Q: We plan to build our own agent interface with the npm version of the Zoom Cobrowse SDK and still let Zoom generate PINs automatically. That combination works, doesn't it?**

It doesn't. The npm distribution must use BYOP (Bring Your Own PIN) mode, in which you supply the PIN code that agents use to join. The `zoom-cobrowse-sdk` skill in the partner-built Zoom plugin for Claude describes two distribution methods. CDN suits most use cases: the agent side is a Zoom-hosted iframe, and the PIN is generated automatically, so BYOP is not needed. npm is for a custom agent UI with full control, through a custom npm integration, and BYOP is required. Automatic PINs therefore come with CDN, and a custom npm agent UI comes with BYOP.